Staff who want Claude's help with a budget spreadsheet, a process document, a plan or a translation need no special approval under Claude Academy's example AI use policy for nonprofits. Neither does everyday work with donors' and supporters' names, contact details and giving history, or with program and client data that is aggregated or stripped of identifiers. The work must happen in the organization's Claude account, names and identifiers are omitted whenever the task can do without them, and human review comes before anything leaves the organization. The example policy files these uses under its "Encouraged" tier.